literature-search, one of the skills in the OpenAlex plugin for Claude, finds scholarly papers on a topic using the OpenAlex index. It reports the papers along with the exact query behind them. Its intended uses include a user asking for papers, studies, evidence or prior work on a topic, or requesting a reading list.